An analyst who wants to change an assumption in a spreadsheet model needs the cells further down the chain to recalculate instead of breaking. Typing "Flex the growth rate from 5% to 10% and show me the impact on terminal value" or "Change the discount rate to 8% and update dependent calculations" gets that result from Claude for Excel. This add-in, available on Pro, Max, Team, and Enterprise plans, edits the values and leaves the formula relationships in place, so dependent cells recompute correctly.